**One of my Claude requests never seems to pause mid-text the way others do. What in a request limits the pause points?**

Four things can do it under Resumable Messages, the beta feature (header `resumption-2026-10-08`) for continuing stopped turns with a token. Check whether the request:

- goes to a model that can't continue an incomplete block
- includes a strict tool
- sets an output format
- uses `stop_sequences`, which has this effect on some requests but not all

A request in any of these groups can pause only directly after a server tool call or a server tool result. Compare your request with the ones that behave differently, looking at the model, tools, output format and stop sequences.